**Questions and Answers: Who Governs Ask Aya?**

*What is Ask Aya?* It is the Claude-based AI support tool of the National Domestic Workers Alliance (NDWA), described in an Anthropic case study.

*Did NDWA decide on AI from the start?* It did not. The organization first put two questions to 1,000 workers: what problem should be solved, and whether AI belonged in the answer at all. Home care council members then met technology companies in San Francisco in 2024 and reported to a national assembly, which ratified core principles.

*What do those principles say?* According to Alistair Stephenson, NDWA's Chief Strategy and Impact Officer, AI has to enhance the quality of work and not degrade it, and human-centered care has to be at the heart of everything. Three further requirements apply to the tool: it protects worker privacy, it stays opt-in, and it remains worker-governed.

*How do workers take part on an ongoing basis?* Nannies, cleaners, and home care workers, NDWA's three main sectors, have elected leadership councils. An AI working group also meets the product team monthly to weigh in on design decisions and content accuracy.

*What have workers decided themselves?* They chose the name and the logo. They also helped design and vet the product through the board and council structures that NDWA uses for its policy work. President and co-founder Ai-jen Poo said of her elected bosses, "If they say no AI, it's no AI."

*Does the approach have a name?* Stephenson calls it dignity-driven AI: "Dignity-driven AI is the type of AI that serves the people most affected by technology, and where those people aren't treated as an afterthought or a focus group."